Budgeting for a rollout, a training coordinator expects to spend heavily on coaching field staff and asks whether that is always necessary. In the International Rescue Committee's (IRC) Burkina Faso pilot, it wasn't, according to Kristy Crabtree, the IRC's global lead of technology for programs.

Crabtree told Anthropic that tech projects of this kind would normally require a lot more coaching. Here, the teams took the visualization template that she and the Regional Measurement Advisor had made with Claude and ran with it, which she credited to its ease of use. Staff said things like: "I want to change this, and I actually just did it myself." She said they came up with better ideas because they are health professionals working with measurement professionals, and they began tracking targets versus actuals and associated grants, which she wouldn't normally have tracked herself.